The plugin-settings parsing reference in Anthropic's plugin-dev toolkit has one rule for changing a `.claude/plugin-name.local.md` file: "Always use temp file + atomic move to prevent corruption". The script names a temp file after the original, writes the edited content there with `sed`, and replaces the original with `mv`.

```bash
FILE=".claude/my-plugin.local.md"
NEW_VALUE="updated_value"

TEMP_FILE="${FILE}.tmp.$$"
sed "s/^field_name: .*/field_name: $NEW_VALUE/" "$FILE" > "$TEMP_FILE"
mv "$TEMP_FILE" "$FILE"
```